**How to start unfamiliar work with Claude Fable 5**

These steps draw on "A field guide to Claude Fable 5: Finding your unknowns," published on claude.com on July 6, 2026. Its author defines unknowns as the difference between what you give Claude and the real constraints of the work. The author observes that the best agentic coders have relatively few, being in sync with the codebase and model behaviors and knowing in detail what they want, yet they still assume some exist. Reducing and planning for unknowns is, the author argues, in many ways the skill of agentic coding, and working with Claude can improve it.

1. **State your starting point.** The author calls this the most important part. Say where you are in your thought process, disclose your experience with the problem and codebase, and treat Claude as a thought partner.

2. **Ask for a blind spot pass.** This is a request for Claude to find and explain your unknown unknowns, the things you have not considered at all, such as the right questions, prior work or potholes. The author uses those literal terms: "I'm working on adding a new auth provider but I know nothing about the auth modules in this codebase. Can you do a blind spot pass to help me figure out my relevant unknown unknowns and help me prompt you better."

3. **Let Claude search.** By the author's account, it goes through a codebase and the internet extremely quickly, knows much more about the average topic than you do, and iterates from failure faster.

4. **After brainstorming, ask to be interviewed.** Give context about the problem to guide the questions: "Interview me one question at a time about anything ambiguous, prioritize questions where my answer would change the architecture."